**Q: I'm matching the highlight styles of the document-critique template by hand. I believe only rejected lines are faded with an opacity rule. True, and what are the color values?**

True. In the playground plugin's document-critique template, from Anthropic's claude-plugins-official repository, `.doc-line.rejected` is the only one of the three line styles that sets `opacity`, at 0.6.

```css
.doc-line.has-suggestion {
  border-left: 3px solid #bf8700;  /* amber for pending */
  background: rgba(191, 135, 0, 0.08);
}

.doc-line.approved {
  border-left-color: #1a7f37;  /* green */
  background: rgba(26, 127, 55, 0.08);
}

.doc-line.rejected {
  border-left-color: #cf222e;  /* red */
  background: rgba(207, 34, 46, 0.08);
  opacity: 0.6;
}
```

Lines with a suggestion get a 3px solid left border in amber #bf8700. Approved lines use green #1a7f37, and rejected lines use red #cf222e. Each style also adds a background tint of its color at 0.08 alpha.